`DISABLE_TELEMETRY` with a value of `1` in Claude Code managed settings is applied without the approval dialog being shown to the user. Managed settings are the policy that an organization deploys to its developers, and the variable sits in their `env` block:

```json
{
  "env": {
    "DISABLE_TELEMETRY": "1"
  }
}
```

A developer whom the policy reaches has nothing to accept for this value. Claude Code applies it and stops sending operational telemetry to Anthropic.